**"Remember for this channel" for brand voice rules**

"Remember for this channel" is the wording that saves an entry to channel memory in Claude Tag, which teams use by mentioning @Claude in Slack. Marketing teams use it to store brand voice rules. This message saves three of them at once:

```text
@Claude remember for this channel: headlines use sentence case, "sign up" is the verb and "signup" is the noun, and the product is never called a platform.
```

Claude then follows the saved capitalization and terminology rules in every later draft in that channel.